**Just enabled dynamic workflows on my Managed Agents agent. Anything I should change when creating sessions?**

Add a session budget. In Claude Managed Agents (beta), a workflow run is a background job in which many agents work through a task in phases, and every one of those agents uses tokens. A session whose agent has `workflows` enabled therefore needs a `budget`, passed to `sessions.create()`. In Python:

```python
session = client.beta.sessions.create(
    agent=orchestrator.id,
    environment_id=env.id,
    budget={"type": "limit", "max_list_cost": {"amount": "2500", "currency": "USD"}},
)
```

The `amount` is a string in cents, so `"2500"` means $25. Remember that workflows are on by default on the `multiagent_20261001` type, so the budget also applies to agents where you never wrote `workflows` at all. To turn workflows off, set `workflows: {"type": "disabled"}` in the agent's `multiagent` block.